**Q: Someone told me that the Roam Research connector for Claude even has tools for deleting things, not just adding them. Is that so?**

Yes, the Roam Research connector's tool list includes both `delete_page` and `delete_block`. They sit alongside `create_page` and `create_block`, the update tools `update_page` and `update_block`, and `move_block`. The list also has `add_comment`, `append_to_daily_note` and `setup_new_graph`. You control what access level each connected Roam graph gets and can adjust it at any time, and every change that Claude makes is attributed to a distinct "(AI)" author in the graph.